Compaction at a token threshold, in beta on the Claude API, writes its summary of older turns inside the very request that reaches the threshold. For that reason it cannot run in the background. An application that is unable to pause while a summary is written should use compaction on demand, also in beta, which does support background operation. A summarizer built by the developer can run in the background too, within the developer's own code.